**Q: My guess is that the LogMeIn Resolve connector isn't limited to Resolve alone, and that one request in Claude could involve another app too, like our chat tool. Is that how it works?**

Your guess is right. The LogMeIn Resolve connector for Claude can be combined with a user's other tools, and its listing in the Claude marketplace names this as one of the things IT teams use it for. The example request it gives involves Slack: "Check this device's alert history in Resolve, then post a summary to our incident channel in Slack." That request has two steps, first looking at the device's alert history in Resolve and then posting a summary in Slack. On the Resolve side, the connector acts within the signed-in technician's existing permissions.